`previewFormat: "markdown"` is one value of the query option `toolConfig.askUserQuestion.previewFormat` in the TypeScript Claude Agent SDK. With this value, the `preview` field on an `AskUserQuestion` option holds ASCII art and fenced code blocks. `AskUserQuestion` is the tool through which Claude asks clarifying questions, and `preview` is the mockup an app can show with an option's label. Options that gain nothing from a visual comparison have no `preview`.

```typescript
options: {
  toolConfig: {
    askUserQuestion: { previewFormat: "markdown" }
  }
}
```